For troubleshooting articles, the `/kb-article` skill in the customer-support plugin of Anthropic's knowledge-work-plugins repository gives Claude four best practices. Symptoms come before causes, since customers search for what they see. Where possible the article offers multiple solutions, with the most likely fix listed first. A "Still having issues?" section points the reader to support. If the root cause is complex, the explanation shown to customers is kept simple.